**The "Prompt copied" toast**

"Prompt copied — paste it in the Claude chat to resolve this gap." This message pops up in the bottom-right corner to tell a user that a prompt is now on the clipboard and where it should go next. Alongside it, the clicked button displays "✓ Copied" for a moment. The feedback follows a click on a row's Plug or Auto-fill button in the Reconciliation Gaps dashboard, which the TRES Finance plugin for Claude Code creates through its tres-recon-gaps skill.